**The recheck after killing a `Terminating` pod's processes**

The recheck repeats the pod listing on a self-hosted Claude Managed Agents Kubernetes cluster to confirm that the pod has left `Terminating`:

```bash
kubectl -n cma get pods -l anthropic.com/role=sandbox -o wide
```

Watch the status, because a new pod can reuse the name. If `Terminating` persists and waiting isn't possible, power off the node's machine, and delete the node only afterward. That ends the node's other pods, whose commands can run again, and holds up all of the node's sessions until the node is repaired or deleted.